**Q: I quit agent view in Claude Code and it printed something about my sessions stopping in a minute. What do I do, quickly?**

Run `claude agents` in your shell before that minute is up. The notice you saw reads:

```text
Background sessions still running will stop in about a minute. Run 'claude agents' to keep them.
```

Agent view (a research preview feature) prints this as it exits when no supervisor is running. The supervisor is the background service that hosts your Claude Code background sessions so they keep working after you close agent view or your terminal. Running the command starts a new supervisor, and your sessions keep running:

```bash
claude agents
```

If you miss the window, the sessions stop, although their saved conversations remain on disk.